**Q: I've built custom tools for Claude before, and each time I had to write the function that does the actual work. So for web search I need my own search backend, right?**

No. The Claude API's web search tool is built in, which sets it apart from the tools you implement yourself. Claude handles the entire search process automatically, so you have no search function to write. Your part is a simple schema that turns the tool on, shown here in Python:

```python
web_search_schema = {
    "type": "web_search_20250305",
    "name": "web_search",
    "max_uses": 5
}
```

Put that object in the `tools` array of your API call. Your organization also has to enable the Web Search tool beforehand at https://platform.claude.com/settings/capabilities.